With Workload Identity Federation, the requests a product's back end sends to `auth.claude.com` can be authenticated by a token that the developer's own identity provider issued. The provider can be any OpenID Connect issuer, and Anthropic publishes guides for common ones. This matters for Linked billing in Claude Platform OAuth (beta), which requires an identity provider that issues tokens to the back end.